A junior in-house lawyer sees that Claude's write-up of a subpoena marks several request categories as likely privileged. He is tempted to tell the IT team to pull those documents from the production right away.

The memo template in the subpoena-triage skill (litigation-legal plugin, Anthropic's claude-for-legal repository) warns against treating that as settled. Its privilege section begins: "Privilege scoping is a first-pass read; final call is counsel's, not this skill's." Two lines carry the tag `[SME VERIFY]`, which flags an item for expert checking:

```
**Attorney-client / work product likely implicated:** [yes/no + which categories] `[SME VERIFY]`
**Other privileges:** [trade secret, HIPAA, state, common interest] `[SME VERIFY]`
```

So both the attorney-client and work-product assessment and the list of other privileges go to counsel for a decision before he acts on them.